`wrong version number` is the error returned when someone tests mcp-proxy, Anthropic's MCP tunnel proxy, like this:

```bash
curl https://<proxy>:8080
```

The `/create-docker-mcp-tunnel` command calls the failure expected. The proxy's listener speaks plaintext WebSocket, and TLS runs inside the WebSocket stream. The command advises against curling the proxy directly and says to verify through a Managed Agent or the Messages API.